Meera has just inherited a logistics service written by someone who left the company. She spends her day in a shell, and she wants help with three things: understanding a tangled routing module, getting through repetitive chores, and managing her commits and branches. She would rather describe what she wants in ordinary sentences than memorize another set of flags.

Claude Code is built for this combination. It is an agentic coding tool, meaning it carries out tasks itself, and it lives in the terminal and understands the codebase it is working in. Anthropic's README for anthropics/claude-code names three ways it helps developers code faster: executing routine tasks, explaining complex code, and handling git workflows. All three are driven through natural language commands, so Meera can ask for an explanation of the routing module in plain English, from the same terminal she already has open.